The funnel-review skill, part of the Saypage plugin for Claude, reviews and optimizes keyword funnels that are already running. A keyword funnel here is the path from an Instagram Reel to a sale by way of a commented keyword and a direct message. Per the marketplace listing, the skill follows each funnel from the Reel's views to comments, DM taps, links sent, page visits and the sales the user reports, and compares funnels with each other.